**Can I log in to Emem with my GitHub account, or does it need something else?**

GitHub works. Emem, the memory plugin for AI agents listed in the Claude marketplace, has you sign in at the moment you connect it, and its listing gives four ways to do so: a passkey, Google, GitHub, or your company's single sign-on.

Signing in is part of how the plugin presents itself. The listing calls Emem "Signed-in memory for AI agents, grounded in the physical world" and says it keeps notes, files and observations private to your account. If GitHub is not convenient, any of the other three methods is listed as an alternative.